# Design note: why a controller upgrade is a sandbox-boundary change

Self-hosted Claude Managed Agents sandboxes on Kubernetes depend on the Agent Sandbox controller. The `cma-sandboxes` Helm chart works with upstream release v1.0.1 of that controller and with the add-on shipped for GKE 1.35, 1.36 and 1.37.

**Reach of the controller.** Every sandbox pod in the cluster, whatever its namespace, is created by the controller. A new controller version should for that reason be handled as a change to the sandbox boundary.

**A dependency to watch.** The controller manages a network policy, but the chart switches that policy off and supplies its own. This relies on the controller honouring `networkPolicyManagement: Unmanaged`. A release that stopped honouring it would alter what a sandbox can reach.

**Procedure before adopting a new version.**

1. Compare the new version's ClusterRoles and bindings with those of the running version.
2. Read the release notes for changes to `SandboxTemplate`, `SandboxClaim`, `Sandbox` and the controller-managed network policy.
3. Upgrade first on a cluster that serves no sessions, run `preflight` there, and run one session.

**What `preflight` tests.** It reads the template as the cluster stores it and dry-run-creates a sandbox. A changed schema or admission policy shows up as a failed check.

**The GKE case.** On GKE the add-on is upgraded by Google together with the cluster, which leaves the third step as the one available to operators. Run `preflight` after each cluster upgrade.